**Briefing: the Operations plugin in the Claude marketplace**

Operations is a plugin listed in the Claude marketplace at claude.com/marketplace/plugins/operations-anthropics. Its listing summarizes it as "Operational workflows: KYC document parsing and rules-grid evaluation." KYC stands for "know your customer," the checks a firm runs on the people and entities it takes on as clients, and AML stands for "anti-money laundering." The plugin includes two skills, one for each half of that summary.

**kyc-doc-parse** handles the parsing. It takes an onboarding packet, meaning the materials collected when an investor or client is brought on, and turns it into structured KYC fields. The listing names five of them:

- identity
- ownership
- control
- source of funds
- document inventory

According to the listing, this skill is the first step of KYC screening.

**kyc-rules** handles the evaluation. It applies the firm's KYC/AML rules grid to an onboarding record that has already been parsed. Three things come out of it: a risk rating, a list of every rule outcome with the rule cited, and flags for whatever is missing or worth escalating. The listing says to use it after kyc-doc-parse.

The two skills therefore form a sequence. An investor or client packet is first converted into a structured record by kyc-doc-parse, and the firm's rules are then applied to that record by kyc-rules.